`npm install @anthropic-ai/google-cloud-sdk` adds the Anthropic SDK for Claude Models on Google Cloud (Anthropic managed) to a TypeScript project. That SDK reaches the first-party Claude API served through Google Cloud and authenticates with a Google bearer token. Once it is installed, code imports the `AnthropicGoogleCloud` client class from the package.

```bash
npm install @anthropic-ai/google-cloud-sdk
```